**`BetaComplianceReviewCaseStatusFilter`**

`BetaComplianceReviewCaseStatusFilter` is the review case status to filter by in the Claude platform's beta Compliance API. A review case is a case that Anthropic sends about flagged messages. The value `"open"` selects cases that Anthropic is waiting for a response to. The value `"closed"` selects cases that Anthropic has stopped waiting on.

```
BetaComplianceReviewCaseStatusFilter = "open" or "closed"
```